**Q: Every package my Agent Skill needs is written down in `SKILL.md`. Dependency box ticked?**

Half of it. Before sharing an Agent Skill, required packages should be both listed in the instructions and verified as available. A list records what the Skill needs, but it doesn't show that the environment can supply it.

Skills run in the code execution environment, whose limits depend on the platform:

- **claude.ai** can install packages from npm and PyPI and pull from GitHub repositories.
- **The Claude API** has no network access and no runtime package installation.

A package that installs on claude.ai may therefore be out of reach on the Claude API. Check each one on your list against the Code execution tool documentation to confirm it is available.